**A channel we set up for Claude just got shared with another workspace. Should I recheck anything on the Bundle side?**

Yes, recheck which Bundles apply there. In Claude Tag, a Bundle is a named set of access, such as connectors, repositories, and plugins, that reaches Claude by being attached to a Slack channel or workspace. Shared channels are treated differently: sharing a channel with another workspace changes which Bundles apply in that channel. What Claude could use there before the share is therefore not a reliable guide to what it can use now. If your scripts manage access through the Claude Tag API, which is in beta for Claude Enterprise organizations only, account for shared channels as a separate case.